The Analytics Chat tab in Claude, where you ask plain-language questions about organization usage, can be missing for some accounts. Check two things when that happens: that your organization is on the Enterprise plan, and that your account has access to the analytics dashboard. If you're an admin and still don't see the tab, contact your Anthropic account team.